A spending alert that runs shortly after midnight UTC should treat yesterday's Claude cost figure as provisional, since the latest reported day can be incomplete. It also won't see the day that has just begun, because cost data is daily and each UTC day waits until it is over to appear. Those limits belong to `/v1/organizations/cost_report`, the Cost API in the legacy Usage and Cost API for Claude Console organizations.